etoro's plan for 2026 had four parts: rebuild the mobile app, launch a pro desktop platform for active traders, open an App Store to outside developers, and carry a new brand across the world. Each part had to function across trading, investing, wealth management, and neo-banking, and had to hold up to regulators in multiple markets. Yoni Assia, etoro's founder and CEO, said in Anthropic's case study: "The ambition is not to build a trading app with AI added to it."